"Out of money" is the single label that a board-game rules assistant shows its support team, although three publishers with empty wallets produced three different errors. The app charges each publisher's Claude organization through Claude Platform OAuth linked billing (beta), and the codes in `error.details.error_code` on `/v1/messages` separate the cases.

| Publisher's state | Error |
| --- | --- |
| Billing set up, no credit when the request arrives | 402 `linked_organization_spend_limit_reached` |
| Credit runs out after Claude starts a reply | Usually `linked_organization_billing_unavailable` |
| Billing never set up | 403 `user_profile_not_billable` |

Timing divides the first two rows, and the existence of billing divides them from the third. Treat the middle row as a likely cause only: a suspension of the publisher's organization can also cut a reply and produce the same code. A handler that looks only for `402` misses the publisher that has no billing yet.